Canva and Figma each have a plugin in the Claude Marketplace that connects the product to Claude. The Canva plugin performs four actions on Canva designs: it searches, creates, autofills and exports them. The Figma plugin, according to its listing, generates diagrams and better code from Figma context. Both belong to the marketplace's "Most popular" list.